**Q: If we adopt MCP tunnels, can we shut down the machines that run our internal MCP servers?**

Keep them running. An MCP tunnel on Claude Platform routes traffic to MCP servers inside your private network, and it does not host them. Having one or more MCP servers already running in that network is a prerequisite, and without them the tunnel has nothing to route to. You also run the tunnel stack in your network, deployed with Helm or Docker Compose. Before planning around the feature, note that MCP tunnels on Claude Platform are in research preview, and you have to request access at claude.com/form/mcp-tunnels to try them.